**Q: If someone asks Claude Tag for a metric we haven't defined, the recommended setup has it make a best guess, right?**

No, it asks for the opposite. Claude Tag lets a team tag @Claude in Slack, and Anthropic's Claude Tag guide for startups offers a starter instruction for a self-serve data channel. It opens like this:

```
@Claude remember for this channel: answer from our governed models and the definitions in [data skills repo]. If the data isn’t covered there, say it’s unvalidated instead of guessing.
```

When a metric's definition is unclear, the instruction has Claude ask which one the team means. It also sets the order of a reply: the answer comes first, followed by the number, what's driving it, and any caveat.